"Bespoke dashboard building for a specific question was impossible before," said Melissa Dunham, Jamf's Senior Director of Information Technology, in Anthropic's customer story on the Apple device management company. One example there concerns facilities decisions, which gained data-driven context from a dashboard showing office patterns at every Jamf location. The dashboard was made with Claude, without any technical help, by one person working alone: Jamf's Facilities Director.